**My agent on Bedrock can't find its memory directory. What path is the memory store mounted at?**

It has no path. Claude Managed Agents on Amazon Bedrock (beta) doesn't mount a memory store as a directory. The agent uses memory through the memory toolset, so add `memory_toolset_20261030` to the agent's tools.

Check the permissions when you do. A permission policy controls whether tool calls need your approval, and this toolset defaults to `always_allow`. The agent can therefore write memories and delete them without asking. If a person should approve those calls, set this policy in the toolset's `default_config.permission_policy` and on every `configs` entry that names another policy:

```json
{"type": "always_ask"}
```